After an update, a backend developer notices that the Code tab in Claude Desktop no longer picks up the status of her GitLab merge requests. A teammate working in a GitHub repository sees no difference, and another group using Gerrit reports the same loss that she has.

The cause is the managed key `disableNonessentialServices`, which her administrator has set. Claude Desktop v4.23118.0 (2026-11-05) made that key also stop the Code tab from reading the status of GitLab merge requests and Gerrit changes. GitHub is not affected, which explains her teammate's experience.

Nothing is wrong with her repository. While `disableNonessentialServices` applies on v4.23118.0 or later, the Code tab does not read GitLab or Gerrit status, so she either checks it in GitLab itself or asks the administrator whether the key needs to stay on.